"Email updates from Anthropic" is on by default for Claude Enterprise organizations, but it may already be off in some of them. That can be the case if the organization asked Anthropic to stop emailing its members before the setting existed. An Owner in that situation can turn it on or leave it off. The setting governs emails about new features, tips, and occasional offers.